`/claude-api latency-optimize` is a command that comes with the Claude API skill. The place to run it is Claude Code:

```
/claude-api latency-optimize
```

The command deals with latency, the time a model takes to process a prompt and generate output. It is intended for applications that call the Claude API, where it finds the waits and tries out changes that reduce them.